# Code review: a CI job that deploys an MCP tunnel chart

A pull request adds this bash step to deploy the tunnel stack for a Claude Enterprise MCP tunnel, the Kubernetes workload behind the MCP servers that an organization adds as connectors in claude.ai.

```bash
helm install tunnel-prod \
  oci://us-docker.pkg.dev/anthropic-public-registry/charts/tunnel:$CHART_VERSION@$CHART_DIGEST \
  -n mcp-tunnel -f values.yaml
```

**An unset variable changes what gets deployed.** Nothing halts the job when `CHART_DIGEST` is blank. Helm doesn't fail in that case; it installs whatever chart the registry is serving, which may differ from the one that the team verified. The script has to exit on an empty digest.

**The release name is wrong.** `tunnel-prod` lacks `mcp-tunnel`, which has to stay in the name.

**No render comes first.** A `helm template` run from the directory containing `values.yaml` produces manifests for review. Every `image` in them should carry a verified digest, except an image that the team built on a verified one for a forward proxy, which has the team's own digest.

**The job never waits.** A rollout check belongs after the install.

The revised steps:

```bash
: "${CHART_DIGEST:?chart digest is empty}"
CHART="oci://us-docker.pkg.dev/anthropic-public-registry/charts/tunnel:$CHART_VERSION@$CHART_DIGEST"

helm template mcp-tunnel "$CHART" -n mcp-tunnel -f values.yaml > rendered.yaml
```

```bash
# after rendered.yaml has been reviewed, with CHART set as above
helm install mcp-tunnel "$CHART" -n mcp-tunnel -f values.yaml &&
  kubectl -n mcp-tunnel rollout status deployment/mcp-tunnel
```

**The pins live only in CI settings.** Write the chart version and the digest down next to `values.yaml`, since every later change to the install requires both. The runner also needs Helm 3.19 or later.